**Q: My alert for Claude Code auto mode classifier outages fires on `classifier_verdict` = `"unavailable"`. Is that enough?**

It can miss a partial outage. On the `claude_code.tool_decision` OpenTelemetry event, `classifier_verdict` (Claude Code v2.1.301 or later) is `"unavailable"` when the request to the classifier failed and the call was denied. A check that fails partway through, however, can end as `"block"`, the value that normally means the classifier blocked the call.

As a result, a partial classifier outage can appear in your telemetry as more blocks, with no matching rise in `"unavailable"`. Watch the number of `"block"` verdicts as well, and consider an outage as one possible explanation when it jumps.